**Finding what is unpaid in Airwallex**

Filtering Airwallex invoices on payment status alone also catches voided ones, since an invoice marked `VOIDED` keeps reporting `UNPAID`. Anthropic's small-business plugin therefore pairs `payment_status: UNPAID` with `status: FINALIZED`. Its notes add three details. Dates in `from_created_at` and `to_created_at` must end in an offset written as `+0000`, as a final `Z` is rejected on the invoice list. Matching to the ledger means looking in `metadata`, where that invoice number appears when present, because `number` is Airwallex's own. Names and emails come from `retrieve_billing_customer`, as rows hold only `billing_customer_id`. The tool concerned is `list_billing_invoices`.